**A one-person IT team picks a first step**

Dario is the only administrator at an architecture practice with sixty machines. He has read about containers, proxies and audit logs for the AI tool connectors his colleagues install, and he cannot do it all this month.

Those connectors are local Model Context Protocol (MCP) servers, and an administrator unsure where to begin should start with two things. One is an inventory of MCP client configurations across the fleet; these files live in known locations on each platform, so endpoint management tooling can collect them. The other is a short allowlist of approved servers, with pinned versions.

Everything outside both the inventory and the allowlist gets treated like any unapproved software. That approach fits because local MCP servers are ordinary software installed by users, and governing them is existing endpoint and software governance with a new package type.